**Q: After I forced a Jackson version in our Gradle config, the build passed but the Anthropic Java SDK blew up when the app ran. Why would those be related?**

The SDK uses Jackson to serialize and deserialize JSON, and it checks the Jackson version at runtime. If it detects an incompatible one, it throws an exception. Overriding the default version in a Maven or Gradle config is a typical way to end up there.

Two numbers matter. The SDK depends on Jackson 2.19.4 by default, and it is compatible with 2.13.4 or higher. Check which version your override resolves to. Anything below 2.13.4 is outside the compatible range, so either raise it or remove the override and let the default 2.19.4 apply.